On a train home from a job site, an electrician named Tomasz is partway through buying a paid plan for Claude on his iPhone. He pressed the button that said "Upgrade" and has now paused, unsure whether he is done or still has to say which plan he wants.

A choice remains. In the Claude app for iOS, the tap that comes after "Upgrade" on the "Get more Claude" card is "Get Pro plan," and that is how Tomasz selects Claude Pro. The order matters for anyone retracing the path: the side menu, then the gear (or initials or photo) at the bottom left, then "Upgrade" in Settings, then "Get Pro plan." Once he has tapped it, he follows the payment instructions to complete his in-app purchase.